**How far `confirm:yes` and `confirm:no` reach in Claude Code**

`confirm:yes` and `confirm:no`, two actions in Claude Code's `Confirmation` keybinding context, are what dialogs use to accept and cancel, including dialogs that ask no yes-or-no question. As a result, binding a bare letter such as `y` or `n` in that context makes the letter act on dialogs that never display it as a key. No binding is needed for a dialog that shows `y` and `n` as its keys, since that dialog reads the letters itself.